`api.wif.workspaceId` affects where a new tunnel is created by Anthropic's MCP tunnel Helm chart (MCP tunnels are a Claude Platform research preview). With programmatic access and an empty `tunnel.id`, the chart's setup component creates the tunnel in the workspace that the federation rule targets. That is the organization's default workspace unless `api.wif.workspaceId` is set. The new tunnel's ID and domain are written to the `mcp-tunnel` Secret.

```yaml
api:
  wif:
    workspaceId: "wrkspc_..."
tunnel:
  id: ""
```